# Ticket template: customer stuck at `pending` with `storage` inactive

Copy this template for a customer of our platform whose Enterprise Frontier Safeguards (EFS) feature won't turn `active` on Claude Platform.

**Qualifying question.** Did we mark this customer as eligible while our organization had only the zero data retention (ZDR) terms? A mark from that period keeps `storage` set to `inactive` and can hold the status at `pending`. If the answer is no, close this template and ask the Anthropic account team.

**Steps, to be completed in this order**

| # | Action | Done when |
| --- | --- | --- |
| 1 | Finish setting up our organization | Setup is complete, including the EFS terms |
| 2 | Ask the account team whether we can mark this customer for EFS | They have confirmed |
| 3 | Deal with the customer's ZDR requests | They are on 30-day retention or paused |
| 4 | Remove the mark | The old mark is gone |
| 5 | Mark the customer again | The new mark exists |
| 6 | Check the customer's status | Anthropic has approved the user profile |

**First gate, between steps 2 and 3.** Having sent the question isn't enough. The steps after it end the customer's ZDR, so we wait for the account team's answer.

**Second gate, after step 6.** A fresh mark doesn't clear us to route traffic. The customer's requests stay out of any workspace with EFS on until Anthropic approves the user profile.